**Worked Example: Checking a Tidy-Up Plan Against Noteplan's Listed Abilities**

Suppose a NotePlan user on macOS has a project spread over many notes and wants to put it in order. The plan has four steps, and each can be compared with what the Claude marketplace listing claims for Noteplan, an MCP server for the NotePlan app.

1. **Gather the project's notes.** The listing says the server can search all notes using full-text and property filters, which covers this step.
2. **Update the contents.** The user wants to read each note, correct some tasks and write a new summary note. Reading, creating and editing notes and tasks are all listed abilities.
3. **Rearrange the material.** Organizing folders, spaces and tags is on the listing as well.
4. **Deal with a template and a theme.** The listing includes control of templates and themes, along with NotePlan's plugins.

All four steps fall within the listing's description. The server does its work through a set of twelve tools: `noteplan_get_notes`, `noteplan_manage_note`, `noteplan_edit_content`, `noteplan_paragraphs`, `noteplan_search`, `noteplan_folders`, `noteplan_filters`, `noteplan_eventkit`, `noteplan_memory`, `noteplan_ui`, `noteplan_plugins` and `noteplan_themes`. The listing supplies the names of these tools without assigning them to individual tasks, so this example matches the steps to capabilities and leaves the choice of tool open.